A corporate secretary at a logistics company has a board meeting behind her and a stack of slides on her desk. She wants a complete write-up of the meeting, plus some way to catch mistakes before the directors see it.

Step 5 of the board-minutes skill in Anthropic's corporate-legal plugin (GitHub repository anthropics/claude-for-legal) covers both needs. It tells Claude to produce the full draft of the minutes and then add a review checklist after the draft. The checklist opens with this line:

```
REVIEW CHECKLIST — please verify before circulating:
```

The skill describes board minutes as a legal record that must be accurate and complete enough to hold up in a financing due diligence review, a regulatory inquiry or an M&A data room. She therefore works through the checklist items, such as attendance, quorum and resolution wording, before the minutes go out.